An invoice categorizer has always sent `temperature` 0.2 from its OpenAI SDK code. When the developer tries `claude-opus-5-6` by changing the base URL, key and model name, each call comes back with a 400 error.

The fix is to remove the field. Through the OpenAI SDK compatibility layer, Anthropic's way of calling the Claude API from an OpenAI client, Claude 4.7 and later models and Claude Mythos Preview return a 400 error for any `temperature` under 1.

The layer's general range for `temperature` runs from 0 to 1, both ends included, and a higher value is capped, so 1.5 is treated as 1. The invoice tool's 0.2 falls inside that range, and the below-1 restriction does not cover earlier models such as Claude Sonnet 4.6. Sending `temperature` together with `top_p` in one request also returns a 400 error.